A marketing tool lets editors leave extra instructions while an agent drafts a campaign. Its developer wrote a loop that checks the session every second and holds each instruction until the agent looks finished.

That wait is unnecessary in Claude Managed Agents. Events can be sent at any time with the beta SDK method `client.beta.sessions.events.send()`, which has that name in both Python and TypeScript. No particular session status is needed to enqueue them, and user events are processed in order.

There are two exceptions to handle. One is `stop_reason: requires_action`, which means a call is waiting on the client, such as a custom tool result or an approval. The other is `budget_reached`, which means the session is paused at its spending cap. In those states only settle events, such as tool results and confirmations, are accepted. With async tools, a session waiting on the client usually accepts a `user.message` anyway.